The project-document-not-found error is a 404 response of type `not_found_error` in the Claude Compliance API. It signals that the project document ID in the request does not exist or that the document has been deleted. Its scope is narrow: it covers text project documents, whose IDs take the form `claude_proj_doc_...`. Project files are outside that scope and do not produce this error.